The storage graph at a dental-supply distributor looks wrong. Objects left the listing of its Claude-connected Amazon S3 bucket yesterday, yet the stored size hasn't dropped, and the developer suspects a monitoring bug.

Versioning explains the lag. With Enterprise Frontier Safeguards (EFS, beta) customer-owned storage on Claude Platform, Anthropic deletes objects under `slab/` and `media/` through the maintenance role. The bucket keeps versions, so a delete from that role does nothing more than place a delete marker on the object. The old version is still stored.

Permanent removal belongs to the bucket's lifecycle rules. They delete each old version at least 3 days after the delete and afterward remove the delete marker. The developer should allow 3 days or more before expecting a deleted object's space to be freed.